Four departments of a city transit agency run planning assistants on different Claude models, and the agency wants to consolidate on Claude Opus 5.6 without abandoning ongoing threads. Which threads arrive with their reasoning intact?

Preserved thinking answers this per pair of models. A thinking block holds Claude's reasoning from an earlier turn, and Claude Opus 5.6 reads the ones produced by itself, Fable 5.2, Mythos 5.2, Opus 5.5, Opus 5, Sonnet 5.6, Sonnet 5.5, and Haiku 5.5. Threads from those models keep their reasoning, though blocks from some of them work only in the producing account or a linked one.

The gaps are Claude Fable 5.1, Mythos 5.1, Fable 5, and Mythos 5. Opus 5.6 can't read their blocks, so the API drops them for that request, doesn't bill them, and raises no error. Either way, change the model ID and send the full history.